Claude Models on Google Cloud (Google managed) comes with setup steps of its own for companies that start offering Enterprise Frontier Safeguards (EFS) to customers. These Google Cloud setup steps for platforms are followed instead of the other EFS setup steps. EFS gives eligible customers supported models with safety data stored in a bucket that the company or the customer holds. Support on this offering is beta, uses the Messages API, and names Claude Fable 5.2, Claude Fable 5.1 and Claude Fable 5, all from the Fable family.